The spotify-ads-request-builder agent is included in the Spotify Ads API plugin, a Claude marketplace plugin for managing Spotify ad campaigns, audiences, assets and reporting through conversation. Its description says to use it when the user describes an advertising task in natural language and needs that task translated into Spotify Ads API calls.